**`DANGEROUSLY_BIND_ALL_INTERFACES` (MCP Inspector)**

`DANGEROUSLY_BIND_ALL_INTERFACES=true` is the opt-in that the MCP Inspector requires before it will bind all network interfaces. Without it, `HOST=0.0.0.0` is refused.

```bash
HOST=0.0.0.0 DANGEROUSLY_BIND_ALL_INTERFACES=true npx @modelcontextprotocol/inspector
```

Binding one specific non-loopback address needs no opt-in, because that is a single deliberate exposure rather than every interface at once. The default bind address, `127.0.0.1`, is a security boundary, since the Inspector's backend spawns processes on the machine.